Staff at a coding bootcamp write practice projects in a dozen languages, and an agent builds each one to confirm that it compiles. The builds download from so many unpredictable places that a list of hosts never stays complete.

On self-hosted Claude Managed Agents for Kubernetes, the matching value in `cma-values.yaml` is `egress.mode: publicInternet`. The sandbox pod that runs the agent's commands can then reach your servers, the dispatcher that hands out sessions, a DNS server and the public internet.

The cost is that code in the sandbox can send any data it can read to the internet. The mode is meant only for commands that need the whole internet, run by agents that handle neither sensitive data nor untrusted content. If the bootcamp expects to point this agent at code uploaded by outsiders, it should pick the narrower `gateway` or `closed` mode before installing the sandboxes chart.